Diners type freely into a restaurant reservation app's Claude assistant, and the developer has settled that the input is open. She now looks at the other direction: what can appear on the screen?

That is the second of two questions for classifying an offering on Claude Platform: can end customers (her own customers) get back whatever they ask for? Output is open-ended when they can have Claude produce almost anything, such as code, essays or a video of any scene. Output is limited when they receive only what the product allows, such as catalog listings or answers about their own bookings. If a diner can request a poem and get one, the answer is yes, and with open instructions the assistant is promptable. If the app enforces replies about the diner's own reservations only, the answer is no and it is non-promptable.